**Which kinds of Zoom apps need PKCE, and can a backend server skip it?**

PKCE (Proof Key for Code Exchange) is for public clients, meaning apps that can't securely store secrets. The zoom-oauth skill in the partner-built Zoom plugin (anthropics/knowledge-work-plugins) marks four client types as ones that should use it. Mobile apps can't securely store the client secret. In single page apps, the JavaScript is visible to users. A desktop app's binary can be decompiled. Client-side Meeting SDK apps run on the user's device. For a backend server, the skill lists PKCE as optional because the server can keep secrets, though it notes that PKCE still adds security there.